One exclusion in Access Transparency concerns where data is kept. The feature normally writes an `anthropic_access` activity to the Compliance API Activity Feed each time an Anthropic employee views an organization's covered content. On Claude Platform (the Claude API), however, Access Transparency has no record for data in customer-owned storage, so that data lies outside what the feature reports.